Anthropic's customer-escalation skill, from the customer-support plugin in anthropics/knowledge-work-plugins, picks an escalation target in the fourth step of its workflow. The choice is among five: L2 Support, Engineering, Product, Security, or Leadership. L2 Support means senior support or technical support specialists, the tier above frontline support. Claude identifies the right target using the escalation tiers that the skill defines.